**Everything about our Claude Tag channel lives in the Terraform file, so swapping to a new Slack channel should reproduce it exactly. Am I missing something?**

Terraform doesn't show all of a channel's configuration; its list of plugins is one example. Changing `slack` replaces the resource, and the new channel receives none of that configuration and none of the old channel's sessions or memory.

Before you apply, open the old channel in claude.ai and check what is configured there. Export any transcripts you must keep as well; they name the channel by its agent ID. The old channel's removal from Claude Tag can't be undone. The Claude Tag API is in beta and available only to Claude Enterprise organizations.